**We normally allow five minutes of clock drift, and our replay cache goes down now and then. Is that fine for Claude auto-connect?**

Neither is acceptable for Enterprise Managed Auth (auto-connect, on Claude Team and Enterprise plans). When your authorization server validates the identity assertion, the signed JWT Claude presents, `exp` must not have passed and `iat` must not be in the future, and the clock skew you allow can be at most 60 seconds.

For replay protection, accept each `jti` (the assertion's identifier) from a given issuer only once, and remember it until `exp` plus your clock skew. If `jti` is missing, or you can't check it because the cache is down, reject the request with `invalid_grant`.